claude.ai/customize/connectors is the page where you add MCP (Model Context Protocol) servers to claude.ai as connectors so that Claude Code can use them. After adding a server there, finish whatever authentication it requires, also in claude.ai. On Team and Enterprise plans, an Owner can add servers for the organization. Claude Code picks up the connectors when it is logged in with a claude.ai subscription, and `/mcp` shows them.